A marketing lead at a food company has two ideas: one name hints at a quality the product doesn't have, and the other borrows a town's name. The `/ip-legal:clearance` skill in the ip-legal plugin of Anthropic's claude-for-legal repository checks both in its knockout table of intrinsic trademark bars. According to the table, a mark is deceptive or deceptively misdescriptive when it misrepresents a material feature; Claude flags it when the mark suggests a quality the goods don't have and that quality would matter. A mark is primarily geographically descriptive or deceptive when it is primarily a place name and the goods come from that place, or don't. The flag applies to a place plus a generic term, or a place name on goods where customers would assume that origin. These are flags for attorney review, not conclusions.